**Glossary of the less common action verbs in `aws-external-anthropic`**

IAM actions for Claude Platform on AWS are named `VerbNoun`. Most begin with a familiar verb such as `Create`, `Get` or `List`, but the entries here do not, and wildcards on the familiar verbs do not match them.

**Register.** `RegisterKey` adds an external key through `POST /v1/organizations/external_keys`.

**Disable.** `DisableKey` is required for `DELETE /v1/organizations/external_keys/{id}`. The read routes for keys use ordinary verbs: `ListKeys` for the collection and `GetKey` for `GET /v1/organizations/external_keys/{id}`.

**Reveal.** This verb marks reads under `/v1/compliance/review`. `RevealAccountComplianceReviewCases` authorizes both `GET /v1/compliance/review/cases` and `GET /v1/compliance/review/cases/{id}`. `RevealAccountComplianceReviewNotices` authorizes `GET /v1/compliance/review/notices`, and `RevealAccountComplianceReviewItem` authorizes `GET /v1/compliance/review/items/{id}`. The neighboring route `GET /v1/compliance/activities` uses `ListComplianceActivities` instead. CloudTrail logs all of these as Management events.

**RespondTo.** `RespondToAccountComplianceReviewCase` authorizes answering a case with `POST /v1/compliance/review/cases/{id}/respond`.

**Test.** `TestAccountTelemetryDestination` authorizes `POST /v1/organizations/telemetry_destinations/{id}/test`.

**Add and Remove.** `AddTelemetryDestinationWorkspace` and `RemoveTelemetryDestinationWorkspace` attach or detach the workspace named in the route, and only on a destination whose **Workspaces** option is **Selected**.

The last three actions are half of the write surface for telemetry destinations. The other half is `CreateAccountTelemetryDestination`, `UpdateAccountTelemetryDestination` and `DeleteAccountTelemetryDestination`. A policy that denies only `aws-external-anthropic:Create*`, `Update*` or `Delete*` still lets a principal add and remove workspaces, so blocking every write under `/v1/organizations/telemetry_destinations` takes a deny on all six actions.